**Ending versus holding pull request news in a thread**

To end a Cowork thread's following of a pull request for good, ask Claude to stop; until then, it stays followed. Other actions only delay the news. After a message in the thread is deleted, updates wait for a message that the user writes there. After **Stop** is pressed in the thread, a message from either the user or the project's chat releases them, and **Stop** in the project's chat holds every thread that a user's message began. The setting is Claude Desktop with an organization's own model provider, project coordinator on, GitHub connector set up.